**Two sessions on one computer that can't find each other**

Running on the same physical computer isn't always enough for two Claude Code sessions to talk. If one runs natively on Windows and the other inside WSL 2, neither can message the other. If one runs in a container and the other on the host, the result is the same. Placing both sessions inside the same container works, also on a self-hosted runner. These are reachability limits of Claude Code's cross-session messaging.